# Decision guide: destroy, clear, or let go of a Claude Tag resource

Anthropic's Terraform provider has three resources for Claude Tag (beta, Claude Enterprise organizations only), and destroying each one has a different effect. Choose the action from the outcome you want.

**The channel should be gone from Claude Tag.** Destroy `anthropic_beta_claude_tag_slack_channel`. The channel is removed together with its sessions and memory, and there is no way to undo it.

**The channel should stay, but Terraform should stop tracking it.** Use a `removed` block. The alternative is to drop it from state first and delete the resource block afterward. For a resource named `support`:

```bash
terraform state rm anthropic_beta_claude_tag_slack_channel.support
```

The channel resource's `deletion_protection` argument, a guard against destroying the channel, is on by default, for imported channels too. It blocks neither a `removed` block nor `terraform state rm`, so you can leave it on.

**The Bundle should come off a channel or workspace.** Destroy the `anthropic_beta_claude_tag_bundle_target`, the resource that attaches a Bundle. The Bundle is detached. To leave it attached while Terraform stops managing the attachment, use a `removed` block or `terraform state rm` as above.

**Terraform should stop managing a Slack workspace.** Destroy `anthropic_beta_claude_tag_slack_workspace`. The workspace keeps whatever settings it has.

**The workspace's settings should be cleared as well.** Destroying alone won't do it. Apply `settings = {}` first, then destroy. Two cautions apply: that apply can turn Claude on or off for the entire workspace, and it fails when the workspace stores a restricted runner pool.